A contractor is closing out a finished project and tearing down what he built. Terraform refuses to remove the bot identity he created in the client's Anthropic organization, although he never configured any safeguard.

The safeguard is on by default. In the Anthropic Terraform provider (public beta), the `anthropic_service_account` resource, which manages a non-human identity called a service account, has an optional Boolean argument named `deletion_protection`. It controls whether Terraform refuses to destroy or replace the service account, an action that archives it, and it defaults to `true`. Getting past it takes two steps in order. He sets the argument to `false` and applies that change first:

```terraform
resource "anthropic_service_account" "example_service_account" {
  name                = "ci-deploy-bot"
  deletion_protection = false
}
```

Once that change is applied, he can destroy or replace the service account.